**Roaming profiles aren't enough for Claude Desktop on VDI**

A roaming profile leaves out `%LOCALAPPDATA%` by default, and that is where Claude Desktop's data folders are on Windows. On non-persistent virtual desktops, a profile container or a similar tool has to fill the gap. Whatever tool is chosen, FSLogix included, the administrator should check what it actually retains, and confirm that every one of these is covered:

```text
%LOCALAPPDATA%\Claude-Data
%LOCALAPPDATA%\Claude-3p
%LOCALAPPDATA%\Packages\Claude_pzs8sxrjxfjjc
```